**Q: Does anything ask for a go-ahead before the agent changes data in the single-agent-loop-kit support-desk example?**

That depends on which version you run. In the starting system, `app/`, which is a router plus six subagents, nothing asks before a write, and the answer key in anthropics/single-agent-loop-kit lists that among the things an audit should notice. The `single_loop/` version, the same agent rebuilt as a single loop, puts every write through one write gate, and the claims specialist's writes go through it as well.

Eval runs behave differently from a conversation with a person. The eval allows all writes, because it has no customer to ask.